Roster agents are the subagents that a coordinator delegates to in a Claude Managed Agents (beta) multiagent session, and the advisor is not one of them. The advisor is a model that offers strategic guidance mid-turn, and only the primary thread may consult it, so a roster agent has no way to ask it anything. The coordinator's delegation tools pass it over as well. Calling `list_agents` does not show the advisor, and `send_to_agent` cannot deliver a message to it.